**`ctx.mcpReq.signal` and upstream requests**

`ctx.mcpReq.signal` is the signal that tool handlers pass to the upstream API helper in the mcp-builder skill's Node/TypeScript guide for v2 of the MCP TypeScript SDK. Passing it means a cancelled tool call also cancels its upstream request. The helper combines the signal it receives with a timeout and gives the result to `fetch`, so the request aborts when the client cancels the call or after 30 seconds.

```typescript
const response = await fetch(url, {
  headers: { Authorization: `Bearer ${API_KEY}`, Accept: "application/json" },
  // Aborts when the client cancels the call, or after 30 seconds
  signal: AbortSignal.any([signal, AbortSignal.timeout(30_000)])
});
```